**Q: Which platforms get `claude-agent-sdk` wheels, and where are they built?**

The Claude Agent SDK for Python builds five platform-specific wheels. Each one comes from its own runner in the release build and carries its own platform tag:

| Runner | Platform tag |
|---|---|
| `ubuntu-latest` | `manylinux_2_17_x86_64` |
| `ubuntu-24.04-arm` | `manylinux_2_17_aarch64` |
| `macos-latest` | `macosx_11_0_arm64` |
| `macos-15-intel` | `macosx_11_0_x86_64` |
| `windows-latest` | `win_amd64` |

That makes two Linux wheels (x86_64 and aarch64), two macOS wheels (arm64 and x86_64) and one Windows wheel (amd64). On macOS, `macos-latest` produces the arm64 wheel, while the x86_64 wheel comes from `macos-15-intel`. All five are built by the reusable `build-and-publish.yml` workflow in the anthropics/claude-agent-sdk-python repository.